**Switching the provider's Auto mode review from inside Claude Desktop**

Admins who manage LLM gateway settings in Claude Desktop's in-app configuration window can change server-side Auto mode checks there. A control that appears to be off still has to be flipped on and back off in order to turn the setting off. Finishing depends on the goal: a device configured from the window needs **Apply Changes** followed by **Save & Restart**, while the **Export** menu produces a profile for deployment. Look under **Connection** for the toggle labeled **Server-side Auto mode checks**.